# Worked Example: Diagnosing Git Problems After Updating to Claude Code 2.1.323

Suppose a developer on Linux updates to Claude Code 2.1.323 and meets four git-related failures. Each traces to a change in that release.

**Failure 1: worktree creation is refused.** The checkout had been copied with `cp -al`. Claude Code 2.1.323 refuses to create worktrees from checkouts whose `.git` folders are links or hold hard links, a group that also includes git-new-workdir layouts. The developer replaces the copy with a plain clone.

**Failure 2: read-only errors in the sandbox.** A sandboxed `git worktree add` fails, and so does a commit in a second worktree inside the project. On macOS and Linux, the sandbox makes `git worktree add`, `move` and `remove` fail read-only. Commits fail likewise in a worktree the session wasn't started in or given, even one within the project. The developer then sees the same result from `glab config edit --local`. That command, and `glab config set` without `--global` or `--host`, must be run outside the Bash sandbox.

**Failure 3: a git hook can't find a token.** The hook had been reading one of Claude Code's credentials. Most internal git commands, along with Claude Code's own ripgrep, now run without most of its sign-in tokens and API keys. A hook or credential helper running under such a git command no longer finds them.

**Failure 4: a plugin won't install.** One of its git submodules isn't on the commit that its repository records, which now makes marketplace and plugin installs fail. With the submodule corrected, `claude plugin install` shows a warning instead of success, because this plugin's install command writes to stderr. `/plugin` reports the same case the same way.